The cold-start-interview skill of the employment-legal plugin (anthropics/claude-for-legal on GitHub) explains why it has Claude check user-stated legal facts during setup. A wrong fact written into CLAUDE.md, the configuration file the interview produces, "propagates into every future output." The skill calls catching such an error at the setup stage "one of the highest-leverage moments in the product."